# Triage log: four requests about EFS on Amazon Bedrock

A cloud team's help queue received these requests about Enterprise Frontier Safeguards (EFS), which is in beta on Amazon Bedrock. Each entry records how the request was routed and why.

**Request 1: "Send me the setup steps for our internal tools."**
Routed to AWS's setup guide: https://docs.aws.amazon.com/bedrock/latest/userguide/anthropic-efs-enterprise-data-controls.html. That guide contains the procedure for EFS on Bedrock. The requester was told to keep it open afterward, since it is also the reference for storage, keys, and Safety Cases on this platform.

**Request 2: "Our product team wants to give EFS to the customers of our app."**
Routed away from the standard Bedrock setup page, which serves organizations using EFS themselves. Providing EFS to your own customers has a dedicated guide, titled "Offer Enterprise Frontier Safeguards on Amazon Bedrock", and the product team should follow that one instead.

**Request 3: "We plan to use the Cyber Verification Program too. Anything to look at?"**
Answered yes. The requester needs to check what the Cyber Verification Program needs on Bedrock specifically in order to use it there.

**Request 4: "Is there any contract that would make EFS unavailable to a company?"**
Answered with one such case. If a company has a Business Associate Agreement (BAA) with Anthropic, EFS is not currently available to that organization on Bedrock. The counterparty in this rule is Anthropic, so the thing to look up is whether an agreement with Anthropic exists.

The team added the question from Request 4 to its intake form, so that availability on Bedrock is settled before anyone starts on the AWS guide.